**Why new conversations may start on a different model over time**

A Claude Enterprise organization that has never chosen a model will see the starting model for new conversations shift as Anthropic releases and retires models. An organization that has chosen one may still find a particular product starting on something else, because a product that doesn't offer the chosen model uses Anthropic's recommendation in its place. Both behaviors belong to the default model setting, which determines what each new conversation begins on across the surfaces that support it, and which tracks Anthropic's default until the organization sets its own.